**About to run the finished async tool loop tutorial in Python for the first time. How do I tell whether it worked? It seems to just sit there.**

Expect a pause: the stand-in `run_tests` tool sleeps for 10 seconds before returning its fixed summary. The program prints only Claude's `text` blocks. In a typical run, `claude-opus-5-6` calls `run_tests`, waits for the result, and then reports the failed test. It waits either by calling the `wait` tool or by ending its turn, and it might first say that the tests are running. The Messages API loop handles both kinds of waiting. The report's wording changes between runs; one example says that 227 tests passed and 1 failed, and names `test_login` as the failure.